**Q: One of my MCP servers is slow to connect. Do I have to restart my Claude Code session before Claude can use its tools?**

A restart isn't needed. Claude Code has a built-in tool, `WaitForMcpServers`, that waits for one or more MCP servers that are still connecting in the background. After the wait, your request can use those servers' tools in the same session.

You may not see the tool by that name, though. `WaitForMcpServers` appears only when tool search is disabled. When tool search is enabled, the `ToolSearch` tool, which finds and loads deferred tools, handles the wait instead. A missing `WaitForMcpServers` in a session with tool search enabled is therefore expected.